Start at the leaf and work upward to the root when checking that an Access Transparency event belongs to the beta transparency log. The starting material is the event bytes your client retrieved from the Activity Feed, and the target is the latest signed checkpoint (the log's signed commitment to its entries) included in the proof response. What links the two is a sequence of base64 sibling hashes called the audit path, which the Compliance API's inclusion endpoint delivers in `hashes`.